Mei writes Python and Go services, and code reviewers keep pointing out unformatted files that Claude Code just produced. She wants cleanup to follow each change automatically.

The PostToolUse hook in Claude Code fires immediately after a tool completes successfully. Its script receives information about what happened, including the tool output, and matchers filter which tools trigger it. Anthropic's December 11, 2025 hooks article suggests running Prettier, Black, or gofmt after every file write to enforce formatting, so Mei can attach Black or gofmt to her file-writing tools. The same article lists other uses for PostToolUse: logging all file modifications to an audit trail, triggering linters and showing warnings after code changes, and sending notifications when certain operations complete. The hook runs after the tool has finished, so it acts on work that has already been done.